# How to trace subagent activity in a Python Claude Agent SDK app

These steps log when the main agent hands work to a subagent (a separate agent instance) and which messages come from inside it.

1. Import `query`, `ClaudeAgentOptions` and `AgentDefinition` from `claude_agent_sdk`, plus `ToolUseBlock` for type checks.
2. Define the subagent in `agents` and list `"Agent"` in `allowed_tools`.
3. For each message that has content, loop over `message.content` and keep the `ToolUseBlock` instances named `"Task"` or `"Agent"`. Read the subagent type with `block.input.get('subagent_type')`.
4. Test `parent_tool_use_id`, the field included on messages from within a subagent's context.

```python
import asyncio
from claude_agent_sdk import query, ClaudeAgentOptions, AgentDefinition, ToolUseBlock


async def main():
    async for message in query(
        prompt="Use the code-reviewer agent to review this codebase",
        options=ClaudeAgentOptions(
            allowed_tools=["Read", "Glob", "Grep", "Agent"],
            agents={
                "code-reviewer": AgentDefinition(
                    description="Expert code reviewer.",
                    prompt="Analyze code quality and suggest improvements.",
                    tools=["Read", "Glob", "Grep"],
                )
            },
        ),
    ):
        if hasattr(message, "content") and message.content:
            for block in message.content:
                if isinstance(block, ToolUseBlock) and block.name in ("Task", "Agent"):
                    print(f"Subagent invoked: {block.input.get('subagent_type')}")

        if hasattr(message, "parent_tool_use_id") and message.parent_tool_use_id:
            print("  (running inside subagent)")


asyncio.run(main())
```

The logged type isn't always one that the app defined. As of Claude Code v2.1.302, Claude can call the Agent tool with `subagent_type: "fork"` without any setup, which starts a fork: a subagent that copies the conversation so far instead of beginning fresh.